For input, a Claude API ramp limit (the cap on how fast an organization's token usage on a model can grow) follows the same counting rule as cache-aware ITPM, the input tokens per minute rate limit:

- Uncached input tokens count.
- Tokens written to the prompt cache count.
- Tokens read from the prompt cache don't count.

Writing content to the cache uses ramp capacity, while reading it back doesn't.